**Q: The Tana connection for Claude is read-only, isn't it? I assume I'd have to switch over to Tana to save anything new.**

No, it works in both directions. With Tana connected, you can write new items back to your team's knowledge graph, the connected body of knowledge that the team keeps in Tana, without leaving Claude. The tool list on Tana's page in the Claude marketplace includes one named `createItems`. Tana's listing also makes a claim about what happens afterward: "Everything stays connected, searchable, and ready for the next conversation, whether human or AI." In Tana's description, then, the next conversation to use that knowledge may be a human one or one with an AI.